The prompt cache on the Claude Messages API has two scoping properties that matter when comparing cells of a model × effort grid. It is per-model, and the top-level effort setting shapes the rendered prompt. Cells that differ in model or effort therefore cannot be counted on to share cached content, and a mid-conversation change of top-level effort can invalidate all or part of the cache. Any session whose cost is being measured keeps effort fixed, so that invalidation noise stays out of the effort arm's numbers.